**If a page goes over `max_content_tokens`, does the web fetch fail and need a retry?**

No retry is needed. When fetched text runs past the `max_content_tokens` value in the tool definition, Claude's web fetch tool truncates it, and only the shortened content enters the context. The parameter exists to keep token usage under control on large documents:

```json
{
  "type": "web_fetch_20250910",
  "name": "web_fetch",
  "max_content_tokens": 100000
}
```

Treat the number as a close target rather than a hard boundary. The limit is approximate, and the input tokens actually used can differ from it by a small amount, so avoid logic that depends on an exact count. It also covers text content only; binary content such as a PDF is not subject to it.